The prefix `wrkspc_` marks a workspace ID on Claude Platform on AWS. When a KMS key policy for a customer-managed encryption key (CMEK) names specific workspaces under `aws:SourceArn`, that ID, and not the compartment ID, follows `workspace/` at the end of each string. A region and an AWS account ID come earlier:

```text
arn:aws:aws-external-anthropic:<REGION>:<AWS_ACCOUNT_ID>:workspace/<WORKSPACE_ID>
```

The assembled string is the full workspace ARN.